An approval can still fail in **Auto mode** on Claude Desktop 19.9903.1 or later even after the hook was placed in the plugin's `hooks` directory. The cause may be a leftover duplicate in the skill file. Once the skill starts, the duplicate runs instead of the plugin's version, and an approval from a skill's header isn't counted. The fix is to delete the moved hook from the header, which is the `hooks` key of the skill's frontmatter.